Hannah administers AI tools for a marketing agency. The account managers want help inside their slide decks and email, and the creative team wants to try a design tool. She worries that both would slip around the caps she has already set and begins planning a separate tracking sheet.

On Claude Enterprise, her existing limits reach both products. Claude for M365, the set of add-ins for Excel, PowerPoint, Word, and Outlook, is subject to the same organization, group, and per-user spend limits as other surfaces, and to the same model restrictions. Claude Design, which is in beta, bills from the organization's consumption at standard API rates, with organization, group, and per-user limits applying.

To watch the effect of the rollout, Hannah can use Analytics, the spend export, or the Analytics API, where Claude for M365 and Claude Design each appear as a separate product.